An admin or IT team that is asked to bring Claude Cowork to a whole organization has a different starting place from an individual user. The individual gets going by opening Claude, running the guided setup, and pointing Cowork at where the work lives. For an organization-wide rollout, admins and IT should begin with two resources: the enterprise admin guide and the rollout playbook.